Output-limiting guardrails for non-promptable Claude offerings (offerings whose product enforces limits on what end customers send or see) come in two forms. The first uses structured outputs, so that the product returns its own data instead of free text. The second suits products that reply in sentences: Claude answers only from the builder's content, and citations are used to check each reply against it. A single Claude API request can't include both structured outputs and citations.